"Time until the first word appears" is the metric a product analyst wants for a car-rental chatbot, computed for last month's conversations. The developer pages through stored session events looking for the partial-text fragments that customers saw and finds only whole messages.

The chatbot uses live previews in Claude Managed Agents, and the two preview events, `event_start` and `event_delta`, are never persisted. They exist only on the live SSE stream. They do not appear in `GET /v1/sessions/{id}/events` or in any thread's event history, and they carry no `id` or `processed_at` of their own.

History holds the buffered `agent.message`, which is the authoritative record of what was said, but the fragments from past sessions are gone. For future reports, the client that opened the stream with `event_deltas[]` has to note its own clock time when the first `event_delta` arrives and store it.